**Servers are at zero, yet the rename is still blocked. Do I reload the backup?**

*Kubernetes restore of self-hosted Claude Managed Agents. `ALTER DATABASE ... RENAME` failed because something's using the database. We do have a connection pooler.*

There's no need to load the backup again. Some connection is still open, and a connection pooler is one example of what can hold it. Look at `pg_stat_activity`, which lists the connections, close the ones it shows for that database, and then rerun each statement that failed. The swap consists of these two statements, run on the `postgres` database as a database administrator:

```sql
ALTER DATABASE <database> RENAME TO <database>_upgraded;
ALTER DATABASE <database>_restored RENAME TO <database>;
```

If only the second one failed, it's the only one to run again.